`claude_security_access_token_revoked` is an activity type in the Compliance API feed, `GET /v1/compliance/activities`. It records that a user revoked one of their own personal access tokens for the Claude Security API. The revoked token is identified by `token_id`, a tagged ID such as "sctk_...". Some revocations are not recorded, for example those made outside Claude Security, so the feed is not a complete list of revoked tokens.